A custom skill is a skill that you upload yourself, and on a self-hosted Claude Managed Agents server it is the substitute for a prebuilt skill. The server refuses any agent that names one of the four prebuilt skills: `docx`, `pdf`, `pptx`, or `xlsx`. Their source is published at https://github.com/anthropics/skills, so take the skill that you need from that repository and upload it as a custom skill.